Customer-managed encryption keys (CMEK) relate to Access Transparency as a possible trigger rather than a requirement. Access Transparency is the Compliance API audit record of human views of covered content by Anthropic personnel, and it is available to eligible customers without CMEK being in place. Attaching a customer-managed key can, however, turn the feature on. "Can" is the operative word; the Anthropic account representative confirms whether it is enabled for a given organization.